**Where's the complete list of optional features for the `anthropic` Rust crate? I'm auditing our build and want to be sure I haven't overlooked one.**

Go to the reference at https://docs.rs/anthropic. Ten Cargo features (optional parts of the crate) of the Anthropic Rust SDK are easy to find: `admin`, `schemars`, `opentelemetry-0_33`, `test-util`, `native-tls`, and the cloud platform features `bedrock`, `aws`, `vertex`, `google-cloud` and `foundry`. Those ten aren't the whole set, and the docs.rs reference lists the others. Whichever one you pick, the command to turn it on is the same:

```bash
cargo add anthropic --features <feature>
```

The SDK is in beta, and minor releases before version 1.0 can include breaking changes.